**Decision guide: which artifact activity answers the question?**

The Compliance API activity feed (`GET /v1/compliance/activities`) has several activity types about Claude artifacts. Some concern access and others concern only how an artifact is presented, so the right type depends on what is being asked.

*Did an outside person's invitation get withdrawn?* Read `claude_artifact_invite_revoked`. A member took back an invitation for someone outside the organization, and any access it had granted was removed. The activity sits in the artifact owner's organization and names that member as actor. Its `role` shows what the invitation granted, and a missing `invitee_user_id` means the withdrawal came before anyone accepted.

*Did an outside invitation's access level change?* Read `claude_artifact_invite_role_updated`. It covers email invitations in both states, pending and accepted, and is likewise recorded in the owner's organization with the member who made the change as actor.

*Why can the owner not list the artifact again?* Read `claude_artifact_listing_lock_updated`. An organization admin can lock an artifact as unlisted, which stops the owner from relisting it, and can remove the lock. The `action` is `locked`, `unlocked` or `unspecified`. The lock has no effect on who can open the artifact.

*Why do members see this artifact first?* Read `claude_artifact_organization_pin_updated`, which records that an artifact was pinned so that it comes first among the organization's shared artifacts, or that the pin was removed. As with the lock, who can open the artifact stays the same.

*Why is the artifact in a different folder?* Read `claude_artifact_moved`, which covers moves into, out of and between folders, shared or not, by the owner or anyone else. A missing move is not proof that the artifact stayed put: leaving a folder as part of another event, such as the artifact's deletion or the erasure of an account, might not be recorded as a move.